**Recipe: reusing Anthropic's Streamlit support app under your own brand (Python)**

The sample app in Anthropic's customer support agent guide introduces a Claude chatbot as Eva, assistant to Acme Insurance Company. To test-deploy your own bot with it, change the visible wording and keep the structure. In this adaptation for an imaginary travel firm, the history display loop is omitted for brevity:

```python
import streamlit as st
from chatbot import ChatBot
from config import TASK_SPECIFIC_INSTRUCTIONS


def main():
    st.title("Chat with Sam, Northway Travel's Assistant")

    if "messages" not in st.session_state:
        st.session_state.messages = [
            {"role": "user", "content": TASK_SPECIFIC_INSTRUCTIONS},
            {"role": "assistant", "content": "Understood"},
        ]

    chatbot = ChatBot(st.session_state)

    if user_msg := st.chat_input("Type your message here..."):
        st.chat_message("user").markdown(user_msg)

        with st.chat_message("assistant"):
            with st.spinner("Sam is thinking..."):
                response_placeholder = st.empty()
                full_response = chatbot.process_user_input(user_msg)
                response_placeholder.markdown(full_response)


if __name__ == "__main__":
    main()
```

**Change these.** Rewrite the title and the spinner text, which reads `"Eva is thinking..."` in the original. Your task instructions belong in `config`, under the name `TASK_SPECIFIC_INSTRUCTIONS`.

**Keep these.** The instructions travel to Claude as an opening `user` message answered by an `assistant` message of `"Understood"`, written only when the session holds no `messages` yet. `ChatBot`, the class wrapping the Anthropic SDK calls, receives that session state in its constructor. Each new message follows a fixed order: echo the customer's text, open the assistant message with its spinner, create a placeholder, call `process_user_input`, and write the result into the placeholder.

**Run it.** Save the file as `app.py` and start it:

```bash
streamlit run app.py
```

**Know the limit.** Streamlit is a Python framework, so this interface exists in Python alone. A team working in another language can port the `ChatBot` class.